**Q: What pull requests will claude-desktop-buddy accept?**

Anthropic's GitHub repository anthropics/claude-desktop-buddy lists two kinds of contributions that it will take, both in its CONTRIBUTING.md.

The first is corrections to `REFERENCE.md`, the file that documents the BLE (Bluetooth Low Energy) protocol for maker devices. A correction qualifies when the protocol docs are wrong or unclear.

The second is fixes for bugs that stop the reference from working as a reference. The file spells out what that means: the device doesn't pair, doesn't render, or crashes on boot.

The repository is a reference implementation, a worked example of one device that speaks the protocol, and it is not actively maintained. For other changes, such as new features or ports to other boards, the maintainers ask you to fork it.